A history of estimate revisions shows analytical progression, which is the reason given for tracking it. A noisy quarter calls for a different discipline: separating signal from noise in the estimate changes. And once a financial model has been updated, the revised estimates are checked against consensus to see how they compare to the Street, that is, to other analysts' figures. All three instructions are addressed to Claude by the model-update skill, part of Anthropic's GitHub repository anthropics/financial-services.